The gap between "I have an idea" and "it runs" is shrinking again with agents, according to Anthropic's May 26, 2026 event recap, because a person describes a problem and the program appears. The recap called it the calculator feeling, "except the calculator can write a distributed system." The calculator refers to the TI-83 programs Boris Cherny wrote in secondary school. Cherny, Head of Claude Code, suggested in his Code w/ Claude London 2026 keynote that layers such as compilers, typecheckers and build systems had widened the gap.